Audio trouble in an iOS app running a Zoom meeting, whether tied to a change of route or to an interruption, calls for two measures: explicit handling of route changes, and a re-sync of meeting media state once an interruption ends or the app comes back from the background. That guidance is from "iOS Common Issues", the Meeting SDK troubleshooting guide in the Zoom plugin under partner-built in Anthropic's knowledge-work-plugins repository.